**Question:** My SPIFFE vendor's product has no `jwt_issuer` setting. Does that mean the Anthropic half of Claude API federation is different for me as well?

**Answer:** No. `jwt_issuer` is a SPIRE Server setting, and only the issuer-side setup is product-specific. With a SPIFFE issuer other than SPIRE, follow that product's own documentation to configure its OIDC discovery endpoint and the retrieval of JWT-SVIDs (signed JWTs carrying a workload's SPIFFE ID).

While you're there, make sure it populates `iss` and `iat`. Anthropic requires both, and the JWT-SVID spec mandates neither. `iss` must be the value you register as the federation issuer's `issuer_url`.

After that, Workload Identity Federation works the same way for any SPIFFE implementation: the Anthropic-side configuration, acquiring and using the token, and scoping the federation rule all carry over.